Tomás looks after builds for a games studio, and colleagues keep typing "production" or "stage" when the team's tooling expects shorter names. He wants the slash command in their Claude Code plugin to catch the mistake up front.

The "Validated Input Command" example, `commands/build-env.md`, in the command-development skill of the plugin-dev plugin (anthropics/claude-plugins-official) checks its argument with inline bash, the `` !` `` syntax that runs a shell command inside a command file:

```markdown
---
description: Build for specific environment with validation
argument-hint: [environment]
allowed-tools: Bash(*)
---

Validate environment argument: !`echo "$1" | grep -E "^(dev|staging|prod)$" && echo "VALID" || echo "INVALID"`
```

The first argument, `$1`, is matched against a pattern that accepts exactly `dev`, `staging` or `prod`. A match prints `VALID`, and anything else, including "production", prints `INVALID`.